**Q: I've got pages of vendor API docs. How do I get Claude to turn them into something my team can act on?**

Either use Claude's web search feature or paste the documentation into Claude, then ask for "integration risks ranked by likelihood." That suggestion comes from Anthropic's article "How to integrate APIs seamlessly," dated October 27, 2025. According to the article, Claude identifies patterns in the specification and highlights specific issues, including rate limit thresholds, required headers, and field-level nullability (whether an individual field can come back empty, as null). The aim Anthropic describes is for the team to receive concrete action items in place of vague tasks.